**Agent runs out of room on long tasks. Any Claude Academy material for that?**

Go to "Keep an agent inside its context window", the fourth and last module of the Claude Academy course "Give Claude the right context". Its three lessons each take a different approach to long-running AI agents. "Use tokens efficiently so your AI agent can finish long tasks" is about spending tokens carefully. Next comes "Use server-side compaction to keep your AI agent working on long tasks", which teaches the server-side compaction feature. The module closes with "Use the memory tool to save details your AI agent needs later", on storing information with the memory tool so the agent has it further into the work. That lesson is the last one before the course quiz.